For an onboarding video, a tax-filing app's platform lead wants footage of the release note appearing while the deploy is visibly still going. His recordings keep ending too fast. He uses the Python client from the Claude Managed Agents async tools tutorial (beta), where `run_deploy` is a stand-in for real deployment code and sleeps for 2 seconds, short enough that it can beat the draft.

Two steps give the draft time to arrive first. Stretch the sleep to 60 seconds:

```python
def run_deploy(tool_input: dict[str, object]) -> str:
    time.sleep(60)
    if "branch" not in tool_input:
        raise ValueError("branch is required")
    return "Deployed to staging."
```

Then create a new session for the agent, with async tools turned on, put its ID (it starts with `sesn_`) into `session_id`, and run the program again. The wording of the agent's messages will still vary between takes, so he shouldn't script the narration around exact sentences.